**Type hints that appeared in code nobody edited**

A diff for an off-by-one fix should not also annotate unrelated functions, tidy nearby lines, or add a new setting. Claude Opus 4.5 and Claude Opus 4.6 tend to overengineer, and a prompt can confine them to what was asked: no added features, refactoring or "improvements." For annotations in particular, use this wording:

```text
- Documentation: Don't add docstrings, comments, or type annotations to code you didn't
change. Only add comments where the logic isn't self-evident.
```

These limits are the Scope and Documentation rules of Anthropic's sample prompt to minimize overengineering.